An executive assistant has three things left before lunch: pass an approved bill to the finance team, find out which guests have not looked at a dinner invitation, and bring a second mailbox into the same setup.

The Superhuman Mail listing in the Claude marketplace shows an example request for each task. To send email from Claude, its example is "forward the last invoice to finance@acme.co and say it’s approved". To check read statuses, which concern who has opened a message, the example is "who hasn’t opened the exec dinner invite yet?" To manage multiple accounts, the example is "add maya@acme.xyz to Superhuman Mail". He can type the same kinds of sentences with his own addresses. The plugin is described as an email and calendar assistant for Gmail and Outlook.